**What the reference async tool loop covers, and what it leaves out**

Async tools on the Claude Messages API let an application answer a slow tool call at once with a `tool_result` whose `status` is `"running"`, and deliver the outcome later in a second `tool_result` for the same call. Anthropic's reference loop for this feature, written in Python, starts slow calls, holds Claude's `wait` tool calls and sends late results. It is deliberately short, and five things that a production application may need are missing from it:

1. Progress updates from calls that are still running.
2. User messages after the first one.
3. Handling for requests that still fail after the SDK's retries.
4. The cases that arise with server tools, the MCP connector and programmatic tool calling.
5. Settings such as the `thinking` parameter and `fallbacks`.

The fourth item is easy to overlook. The basic loop has no logic for server tools, the MCP connector or programmatic tool calling, so a request that includes any of them calls for extra handling in your code.

The fifth item has a part that the loop already gets right. A response can include thinking blocks, so the loop saves the entire `content` of every response in `messages`, and yours should too. Its output is narrower: it prints `text` blocks only, and any text that arrives inside a `thinking` block never reaches the screen.

Developers working in other languages can start from the docs tutorial "Build an async tool loop". It offers a comparable program in Python, TypeScript, C#, Go, Java, PHP, Ruby and Rust. Each one is presented in five parts, which you place in a single file in the order given. These programs have the same five gaps as the Python reference loop, so switching languages doesn't remove any of the work listed above.